**Was it rejected or just forgotten?**

Picture the owner of a Claude-powered summarizer reading draft grading criteria and noticing that nothing covers tone. If only the accepted criteria appear, the owner is left wondering whether tone was ever thought about. A short entry saying that tone was considered and why it was dropped removes the doubt, and the owner can ask for its return. For this reason an eval rubric proposal shows its work, listing left-out criteria next to included ones with a line on why.